A probabilist named Hana has tried three approaches to a bound herself and would like any automated attempt to keep track of failed routes as well as successful ones.

The solo skill of the math-proof plugin asks for exactly that. It tells Claude to write to `DIR/notes.md`, the notes file in the run directory, whenever it settles something, before reasoning further. The examples it lists are a lemma and its proof, a reduction, a dead end and why it is dead, and the precise statement now being attempted. Writing to the notes does not count as finishing, so Claude is to keep going after each write. If a message is cut off at its output limit, the instruction is to re-read the notes and continue from the last thing written there, and never to start over.